For an in-house practice with one client, having per-matter workspaces turned off is the expected state and calls for no error message. An explanation is given instead: workspaces are off, and anyone who really works across multiple clients can select a private-practice setting after re-running this command:

```
/ai-governance-legal:cold-start-interview --redo
```

This is what Claude is told to do when `Enabled` shows `✗` under `## Matter workspaces` in the practice-level CLAUDE.md. In that state the matter-workspace skill of the ai-governance-legal plugin, in Anthropic's claude-for-legal repository, does not run.